**`gh auth setup-git` for a Claude Code watch on GitHub**

`gh auth setup-git` sets up git to use your `gh` sign-in for all your repositories on GitHub. It's the fix when a Claude Code watch, Claude's ongoing pull request work from `/ship` or `/steward`, shows `terminal prompts disabled` on GitHub. Run it in a second terminal in your checkout:

```bash
gh auth setup-git
```

Running the command ends the watch. Restart it by typing `/steward` at the Claude Code prompt, repeating any `+botname` or base branch that you named before.